**Where extra output from a private policy prompt ends up**

An organization that writes its own private policy prompt for a plugin review may ask for more than the standard verdict. Those extras do not become new fields in the answer; they are placed in `violations`. The answer is limited to five required fields, and that shape is fixed by `policy/schema.json`, a file that ships with scan-plugins, the Claude-based scanning action in the anthropics/claude-plugins-community repository.